"Pin the model" is an instruction in the baseline step of Anthropic's single-agent-loop-kit skill. Claude writes the exact model id in `PLAN.md`, the plan file for the work, and uses that id for every variant, meaning every named version of the system that gets run on the eval. The skill gives its reason in one line: "A comparison across two models measures the models, not the change."